**Cleaning old rows out of errors.jsonl**

*Case 12 of my Claude app eval failed twice with API errors, then passed after I resumed the run. I assume I should delete its two lines from `errors.jsonl` now, otherwise it still counts as broken?*

Leave them. The errors sidecar, which logs attempts that failed before producing a scorable output, is append-only across resumes. A given `(case, rep)`, one repetition of one case, appears in it once per failed attempt, so two lines for case 12 is the expected state. The later success in `results.jsonl` supersedes those error rows, which means the case's outcome is the successful row. The old lines stay useful too: where the call completed, they carry the `model` and `usage` that spend accounting has to count.